**A three-item list as the whole ranking**

A list as short as `["1p5g", "51n3", "ab83"]` can express a complete ranking of search results. Each string is the unique ID assigned ahead of time to a text chunk, and the order of the strings is the order of relevance. Producing it takes Claude much less time than writing out entire document sections. That speed gain is why the re-ranker in Claude Academy's "Claude with Amazon Bedrock" course re-ranks by ID rather than by full text.